**Q: I maintain long unattended Claude Code runs. If a response explicitly says not to retry, does `CLAUDE_CODE_RETRY_WATCHDOG` override that?**

On Claude Code v2.1.311 or later, the watchdog respects it. The variable normally keeps Claude Code retrying `429` and `529` capacity errors past `CLAUDE_CODE_MAX_RETRIES`. When a `429` or `529` for a request outside fast mode comes back marked as not retryable, Claude Code stops retrying that request. The marker is this response header:

```text
x-should-retry: false
```

One exception applies: if the API couldn't check your usage credits, Claude Code still retries the request even though the header is present.